A journalist writing about slow courts needs figures that show how serious the delay is in India. Anthropic's case study on Adalat AI, a legal-tech nonprofit, gives several. It states that India has more than 50 million pending court cases and that the average case takes more than 12 years to resolve. At the current pace, it says, clearing the backlog could take centuries. Two more numbers add context. People awaiting trial make up 76% of India's prison population, and the case study says the burden falls hardest on the poor and marginalized. India also has roughly 20 judges per million people, compared with 150–200 in developed countries. The journalist should attribute these figures to Anthropic's case study.